An event planner drafts venue emails and schedules in Claude, then keeps jumping to another window to check where a booking stands, log a new task or push an item to its next step. All of that tracking lives in Hive, and the back-and-forth breaks his concentration.

The Hive plugin in the Claude marketplace is meant for this situation. Its listing gives three uses: answering questions about current work, creating or updating records, and moving workflows forward, all "without switching tools."

This works because the plugin connects Claude to the user's Hive workspace, where Claude can find and update projects, actions, comments, approvals, goals, resources, timesheets, CRM records and more. After the planner selects "Add to Claude" on the listing and authenticates through his Hive account, he can ask about the state of a project or request an update to a record from within Claude.